**Q: I run informatics for our group and I'm budgeting time for the Claude–Benchling hookup. I figured we'd need to build some custom integration layer first. How much extra work is there?**

Nothing custom is needed if your Benchling tenant already qualifies. The criteria are Benchling AI (Deep Research) enabled, API access through the V3 APIs including the AI Agents endpoint, and Benchling remote MCP (Model Context Protocol) enabled. Once those are met, the only remaining work is connecting Claude to the Benchling connector and authenticating with Benchling login credentials. On Claude Team and Enterprise plans, connecting includes an Organization Owner adding the connector under Admin settings > Connectors with a Server URL from Benchling.